**Four mistaken beliefs about Claude's thinking feature**

Thinking is the step in which a Claude model, such as Claude Opus 5.6 (`claude-opus-5-6`), reasons about a request before answering it. These four beliefs about it are wrong.

*"The model already plans its whole reply, so thinking adds nothing."* Claude produces output one token at a time, and a token is a word or a piece of a word. With no thinking, the opening words are the answer itself, which leaves no chance to try an idea or notice an error beforehand. Thinking supplies that space: Claude restates the problem, tries approaches, checks what they produce, abandons the ones that fail, and then writes the answer from that work.

*"More thinking will fill in information Claude is missing."* It will not. Thinking brings in no new facts. Claude's material remains the prompt, any tool results and its training. If a question depends on last week's sales figures, those figures must arrive in the prompt or through a tool.

*"The response contains Claude's full reasoning as readable text."* Thinking is returned in `thinking` blocks that come before the answer, and such a block carries either a summary or no text at all. The raw thinking is never in it. The full thinking travels only in the block's `signature`, an encrypted copy that Claude can pick up in a later turn.

*"To get this same reply sooner, change the thinking settings."* When the response is already right and the only wish is to have it written sooner, the feature to use is fast mode.